**Cache reads stuck at zero on the Claude API**

When caching is switched on for Claude API requests yet the cache-read token count never rises above zero, the likeliest cause is a value that changes per call inside the prefix. Check the system prompt and each tool description for a timestamp, request ID or user name. Any of these gives every call its own cache key, however similar the text appears, so nothing stored earlier can be reused. Dynamic content in the prefix is the most common way to break prompt caching.